**Which broad roles let Claude see the screen**

Granting a role a broad set of features on a Claude Enterprise plan doesn't always let Claude view a member's screen and operate permitted apps. Custom roles using "All generally available" go without that ability unless they remain selected at the moment it is turned on, while those using "All capabilities" have it. The ability in question is computer use, which is in beta and is reaching organizations gradually.